Mei runs a relay server through which every team at her company sends its model requests. It accepts any employee, stores a permanent key, and writes conversations to a dashboard the whole engineering department can read. Now one team has been granted Specialized Access in Anthropic's Cyber Verification Program and wants to use the relay too.

A customer-operated gateway or proxy in front of the model has to meet three conditions, the same under Red Team Access and Specialized Access:

- It admits only Approved Users (people approved under the grant) or their workload identities.
- It uses a short-lived credential of its own.
- Its logs and transcripts are restricted to Approved Users and the customer's security, IT-administration, or trust-and-safety teams.

Mei's relay fails all three, so she must narrow admission, replace the permanent key, and close the dashboard to everyone else.